# How the Anthropic Python SDK recovers from failed requests

A call to the Claude API can fail for temporary reasons, so the Anthropic Python SDK repeats some failed requests on its own. The default allowance is two retries, which makes three attempts in all. These failures qualify:

- connection errors
- timeouts
- 408 Request Timeout
- 409 Conflict
- 429 Too Many Requests
- 5xx server errors

The status code does not always have the last word. When a response carries an `x-should-retry` header, whose value is `true` or `false`, the SDK obeys that header in place of the status. The pause between attempts comes from the response too when possible: the SDK waits for the period given in the `retry-after` header, or it applies a short exponential backoff.

The `max_retries` option, which defaults to 2, controls the number of retries. It can be set on the client for every request or on a single request through `with_options()`:

```python
from anthropic import Anthropic

# Every request: retries disabled
client = Anthropic(max_retries=0)

# One request: up to five retries
client.with_options(max_retries=5).messages.create(
    max_tokens=1024,
    messages=[{"role": "user", "content": "Hello, Claude"}],
    model="claude-opus-5-6",
)
```

Timeouts deserve attention because they count as retryable failures. A non-streaming request has 10 minutes by default, and the exception for exceeding the limit is `APITimeoutError`. Since a timed-out request is retried twice under the default settings, the timeout and the retry count should be read together when estimating how long a call can take.